**Git-synced plugin updates and the option to wait**

Git-synced updates to member-owned plugins were covered in a Claude Platform release note on January 7, 2027. It reported that such an update could now wait for its content scan. While the update waited, the member kept the version of the plugin that they already had. The wording was "can wait," and it concerned plugins owned by members and updated through Git sync.